**Q: A former engineer walked off with confidential designs. I've never charted one of these. What does Anthropic's claim-chart skill list for a stolen trade secrets claim?**

Look at the template for trade secret misappropriation (DTSA / UTSA). The claim-chart skill's element templates in Anthropic's claude-for-legal repository base it on 18 U.S.C. § 1836 and UTSA § 1, with three elements. The information must qualify as a trade secret: it is not generally known, and it derives economic value from not being generally known. The owner must have taken reasonable measures to maintain secrecy. Finally there must be misappropriation, either acquisition by improper means, or disclosure or use in breach of a duty to maintain secrecy. These are baseline elements, and the template's jurisdiction caveat and your controlling law need review before mapping.